A university's course-advising bot runs on Microsoft Foundry, and a sister campus wants a copy on Google Cloud. Both need long chats condensed with the newest exchanges left verbatim, so the shared team checks where that works.

Keep-tail compaction, which sends recent turns word for word after a summary of older ones, has beta status on six platforms:

- Claude API
- Amazon Bedrock
- Amazon Bedrock (bedrock-runtime)
- Claude Platform on AWS
- Claude Models on Google Cloud (Google managed)
- Microsoft Foundry

Both campuses are on the list. The beta is named `compact-2026-09-04`. One platform handles it differently: on `bedrock-runtime`, the feature is reached through the InvokeModel API, and the beta is sent in the request body. Supported models can differ by platform (Amazon Bedrock lists fewer than the Claude API), so the team should confirm its model for each deployment.